**Q: Can I count on fallback credit every time Claude's server-side fallback kicks in? I'd like to bake it into our forecast.**

Don't treat it as a fixed discount. With server-side fallback (beta on the Claude API and Claude Models on Google Cloud (Anthropic managed)), the API applies fallback credit for you, with no action on your side. It appears on the fallback attempt's entry in `usage.iterations` as cache reads in place of cache writes.

The amount can be zero, though. A turn served by sticky routing, which skips the first model on later turns when you keep `fallbacks` in the request, gets no credit at all. For a forecast, use the `cache_read_input_tokens` values you actually observe on fallback entries instead of assuming a credit on every fallback.